**Getting structured text out of an image or PDF**

Information often sits in a screenshot, a page of notes or a PDF, with no structure that a program can use. Claude handles this through its vision capability, which lets it read the unstructured content and return it as structured text. Python developers who want working examples can find them in a Claude Cookbook recipe dated March 3, 2024, titled "How to transcribe documents with Claude". That recipe calls `claude-opus-5-5` through the Anthropic Python SDK and demonstrates the technique on image files.